**New here. Is asking in a chat the only way to begin a deck or doc in Claude?**

There is a second route. Open the Artifacts page from the Claude sidebar, look under Make something new, and pick the kind you want. Artifacts are the pieces of work Claude builds beside a conversation, such as docs, slide decks, and designs, and that page also holds everything you have already made. Which kinds you can use depends on your plan. Claude Docs, Slides, and Design come with every plan, including Free, while kinds such as Claude Sheets (in beta) need a paid plan.